Containers, a scheduled job and stray projects are the three things to clear when you shut down one Docker Compose host of a Claude Enterprise MCP tunnel. The scheduled job is the install's daily renewal, if the host has one; remove it from the schedule. Stray projects from the same directory appear in `docker compose ls -a` and need `-p <name>` after each `docker compose`. The base command, run in the deployment directory, is:

```bash
docker compose stop tunnel-client && docker compose down
```